**The smooth display is missing on a remote Windows machine**

Noor maintains build servers. On her laptop, Claude Code runs in its flicker-free full-window view, but when she connects over SSH to a Windows machine she gets the older look, even with this in the settings file there:

```json
{
  "tui": "fullscreen"
}
```

This is expected behavior. The `tui` setting chooses between the fullscreen alt-screen renderer and the classic main-screen renderer, but there are two environments where Claude Code keeps the classic one: under tmux `-CC`, and over SSH to Windows. The exception is the environment variable `CLAUDE_CODE_NO_FLICKER=1`, which turns fullscreen on for the session.

Noor sets `CLAUDE_CODE_NO_FLICKER=1` in the remote environment before starting Claude Code. She also makes sure that `CLAUDE_CODE_DISABLE_ALTERNATE_SCREEN=1` isn't set, because with both variables set Claude Code turns fullscreen off.